**I'm new to this. I made a little timer as a Claude artifact and I'd like it to stay on top of my other windows and react to a keyboard shortcut. Can an installed app do that?**

Both abilities belong to the level called "App permissions" in Claude's "Install as app" feature. At that level, an app can ask to use common features that Claude can tightly control, such as creating always-on-top windows, listening for global shortcuts, or sending notifications. It is one of three levels, alongside Default, where an app is limited to what it could do in a browser, and Full computer access. On Team and Enterprise plans, admins can turn app permissions on or off for the organization.